**Am I right that a negative `balanceFactor` means the TRES matching skill goes looking for a bill rather than an invoice?**

Yes. In the tres-invoice-bill-matching skill of the TRES Finance plugin for Claude Code, the `balanceFactor` field on a TRES sub-transaction (one leg of a ledger transaction) sets the direction of the match. A negative value means an outflow, so the skill directs Claude to look for a bill to close. A positive value means an inflow, so it looks for an invoice to close. The skill checks this after choosing the relevant sub-transaction from a transaction hash you supplied, and the direction decides whether invoices or bills in the connected ERP are searched.